**Did Lotte Homeshopping's Claude assistant actually cut QA delays? By how much?**

By 30-40%, according to Anthropic's "The Enterprise AI Transformation Guide for Retail." That reduction in quality assurance (QA) delays is one of three results the guide reports for Moni, the Claude-powered assistant that Lotte Homeshopping deployed through Sendbird for its partner suppliers. The second is reduced product launch timelines across categories. The third is 24/7 partner support with increased satisfaction scores. Lotte Homeshopping, a major Korean home shopping operator, had previously seen launches delayed by communication bottlenecks between its QA teams and product partners.